`agent.thread_context_compacted` is the event that Claude Managed Agents emits each time it compacts a session. Compaction in Managed Agents (beta) is always on: it compacts the session's conversation history so that the history fits the context window. This differs from the Messages API, where threshold compaction has to be requested with a `compact_20260112` edit.